A reviewer at an engineering firm opens an exported Cowork transcript and finds a long file read cut off partway, with a placeholder where non-text content had been. The developer of the export tool suspects a bug, but both effects are default Compliance API behavior for Claude Enterprise session transcripts.

Each tool input is truncated to 10,000 bytes by default, and so is each text entry of a tool result. Up to about 1 MiB is available on request. These limits are identical for local sessions (on users' machines) and remote sessions (in the cloud).

File contents reach the transcript through tool calls, as text only. Here the two families diverge: a local transcript shows a placeholder for non-text content, while a remote transcript omits it. The export tool should request the larger size for long files and should not read a missing image in a remote transcript as an error.